**Self-test: which context settings survive on a message thread?**

Each case is a Messages API request that sets `thread`, the parameter of message threads (beta header `message-threads-2026-08-12`), which keep a conversation on the server between turns. Decide whether threads support the case before reading the answer.

**1. The request sets the `compaction` parameter.** Rejected with a 400 error. That parameter belongs to compaction on demand, which threads don't support.

**2. The request only carries the `compact-2026-09-04` beta header.** Allowed. The header of compaction on demand may be sent on a thread.

**3. The messages contain a `compaction` block with a `signature`.** Rejected with a 400 error. A `signature` comes only from compaction on demand.

**4. The `compact_20260112` edit is used with `pause_after_compaction` left out.** Rejected with a 400 error, since the setting defaults to `false` and threads require `true`.

**5. The same edit has `pause_after_compaction` set to `true` and includes `instructions`.** Rejected with a 400 error. The `instructions` must be absent.

**6. The same edit has `pause_after_compaction` set to `true` and no `instructions`.** Supported. It is the single form of compaction at a token threshold that threads accept, and it is available on the Claude API, Claude Platform on AWS, and Claude in Microsoft Foundry.

**7. Context editing uses `clear_tool_uses_20250919`.** Rejected with a 400 error.

**8. Context editing uses `clear_thinking_20251015` without `keep`.** Rejected with a 400 error, as is any `keep` value other than `"all"`. With `keep: "all"`, the edit is supported.

**9. Which `error.details.unsupported` value points to this group?** On a `thread_unsupported_request` error, the value is `context_management` when the field is present. The other values are `cache_control` (over 4 breakpoints), `fallbacks` (not usable with threads by the organization), `hipaa` and `inference_hooks` (organization settings). The list can grow, and an unknown value calls for sending the full conversation without `thread`.